**`BetaModelInfo` versus `ModelInfo` in the Claude SDKs**

`BetaModelInfo` is the type that the SDK methods on `client.beta.models` return where the non-beta Models methods return `ModelInfo`. The Ruby SDK's full names are `Anthropic::Beta::BetaModelInfo` and `Anthropic::ModelInfo`. The distinction matters in the upgrade to Claude API version `2026-10-21`, since Models calls that send beta headers have to move to the beta namespace and so receive the beta type.